`/claude-api` is a skill in Claude Code that carries current Claude API documentation and can wire cost levers directly into your code. Given the `cost-optimize` argument, it profiles where your spend goes and proposes levers, such as prompt caching or the Batch API, one change at a time. Run it from a Claude Code session:

```
/claude-api cost-optimize
```